**Rubric principle: make the grader earn "satisfied"**

Making the grader earn a satisfied verdict is a rubric rule for Outcomes in the Claude Managed Agents beta. The rubric should demand concrete evidence before the grader passes anything, for example a fetched page, a traced formula or a file:line reference. The reasoning rests on unequal costs. A grader that is too strict costs one extra loop, whereas a grader that is too lenient stops the loop while the bad version is still in place.